Mandatory collection for security and anti-abuse is Anthropic's use of IP address and other signals to infer coarse-grained location at the country/region level. On commercial products such as Claude for Work and the Anthropic API, it has three purposes: ensuring that usage of Claude complies with Anthropic's terms, preventing abuse, and showing users the features available in their region. It is necessary to protect Anthropic's users and business and cannot be toggled off.